The operational notes of the Smart Embed postMessage Bridge Pattern, an example in the partner-built Zoom plugin's phone skill, include two recommendations for handling events from Zoom Phone Smart Embed. The first is to persist `event.id`, if it is present, for idempotency. The second is to keep the event dispatcher, the code that routes incoming messages by their type, tolerant of new event types.